**Four cases that lead to `thread_not_found`**

`thread_not_found`, a 404 error on Claude Messages API message threads, is expected for these async tool results, where running means still in progress and late means sent in a later request:

* Running or late, for a tool that a `tool_addition` block defined
* Late, on a thread that starts at a `compaction` block
* Running or late, after a response with an unfinished server tool call, MCP connector call, or run of Claude's code
* Late, after a response that ended the turn on a thread whose `tools` has a server tool